**I'm sizing disks for our Ubuntu workstations before rolling out the offline Claude Desktop package. How much room should I leave, and does it matter that several people share a machine?**

Budget for two things. The offline Linux package of Claude Desktop on third-party (3P) takes about 3 GB of disk space on the device. It carries the Claude CLI binary and the VM workspace bundle along with the app, and offline installers are much larger than standard ones.

Sharing does matter. Each user who runs tasks also needs the free space listed in Claude Desktop's system requirements, and that space has to be in the user's home folder. On a shared workstation, check the space for the package once, then check the home folder of every person who will run tasks.